**Q: I'm new to this and on a Mac. What exactly do I paste in so Claude Desktop can reach my Desktop and Downloads folders?**

You configure the Filesystem Server, a local Model Context Protocol (MCP) server, in `claude_desktop_config.json`. On macOS, replace the file's contents with this JSON:

```json
{
  "mcpServers": {
    "filesystem": {
      "command": "npx",
      "args": [
        "-y",
        "@modelcontextprotocol/server-filesystem@2.4.1",
        "/Users/username/Desktop",
        "/Users/username/Downloads"
      ]
    }
  }
}
```

Change `username` in both paths to your actual computer username. The server needs Node.js 24 or later, and Claude Desktop must be fully quit and restarted after you save. List only folders you're comfortable with Claude reading and modifying, because the server runs with your user account's permissions.